**Q: I'm new to the Zoom Video SDK on Windows. When my app turns on cloud recording, the file gets written to the user's hard drive, right?**

No. Cloud recording in the Zoom Video SDK for Windows saves session recordings to Zoom's cloud storage. The cloud recording example in the Zoom plugin, part of Anthropic's knowledge-work-plugins repository, lists three features. Your code can start and stop recording programmatically. It can handle recording consent, since participants may need to consent when recording starts. It also receives recording status notifications, which tell the app when a recording has started, paused or stopped.